When a Zoom Video SDK for Linux app should look native on Linux, stay lightweight or integrate with GNOME, the framework to pick is GTK. If the priorities are running across platforms, using modern C++ features or having better tooling, the pick is Qt instead. Both recommendations are made by the Linux Video SDK guide in the partner-built Zoom plugin for Claude, which lives in the GitHub repository anthropics/knowledge-work-plugins.